Tracing a logged API response back to its request file and its transcript message became possible through new links in Claude Code 2.1.274, dated September 17, 2026. With `OTEL_LOG_RAW_API_BODIES=file:<dir>` set, the links came as a new `index.jsonl` plus the `request_body_id` and `message.id` event attributes. Effort also became visible in OpenTelemetry traces in this release: to match the `api_request` event, an attribute called `effort` was put on the `claude_code.llm_request` span.